A nightly Ruby job writes product descriptions for an online furniture shop using the Claude API. When a call fails, the job runs regular expressions over the error message to decide whether it hit a rate limit or an overloaded service. The developer wants something sturdier than text matching.

The Anthropic Ruby SDK's `Anthropic::Errors::APIStatusError` exposes a `.type` field meant for programmatic error classification. After rescuing the error, `e.type` returns a symbol such as `:rate_limit_error` or `:overloaded_error`. Other types exist too, so the code keeps an `else` branch.

```ruby
begin
  client.messages.create(...)
rescue Anthropic::Errors::APIStatusError => e
  case e.type
  when :rate_limit_error then puts "Rate limited"
  when :overloaded_error then puts "Overloaded"
  else puts "Other error: #{e.type}"
  end
end
```

Each branch can then hold whatever handling the job needs for that kind of failure.